**Q: Where does the workspace ID go when `ant` authenticates by federation? I figured the `ANTHROPIC_WORKSPACE_ID` variable was enough.**

The variable alone isn't enough for `ant`. Workload Identity Federation is the Claude API authentication route for non-interactive workloads such as CI, servers and containers. Without a profile, the `ant` CLI doesn't pass `ANTHROPIC_WORKSPACE_ID` into the federation exchange.

When your federation rule needs a workspace ID, store it as `workspace_id` in a federation profile and set `ANTHROPIC_PROFILE` to that profile's name. With an existing federation profile called `ci`:

```sh
ant profile set workspace_id wrkspc_01... --profile ci
ANTHROPIC_PROFILE=ci ant models list
```

`ant profile set` only edits a profile that already exists and never creates one.